**Saving a credit by changing the retry's model**

To hold on to a refusal's token when the chosen model is turned down, point the retry at a model that is a permitted fallback for that particular refusal. Staying on the rejected model is possible only without the token. The Claude API signals this situation in the fallback credit beta (`fallback-credit-2026-07-01`) with ``fallback_credit_token: is not valid for model `{model}` ``, where the placeholder shows the model that the retry requested.